**If train is a random sample, won't the step that proposes fixes for my Claude prompt waste its attention on cases that already pass?**

No. That step, the analyzer in a hillclimb (iterative tuning against an eval), is free to concentrate on the failures inside train. Random drawing decides which cases are in the split, and it doesn't dictate which ones the analyzer studies. Hand-picking the worst-scoring cases is what causes harm: the analyzer then sees nothing but pathological examples, so its fixes target the tail rather than the population. That selection also invites regression to the mean, where low scorers rise on re-run by chance. Draw train at random, stratified by `tags[0]`, and let the analyzer focus from there.